# Design note: access risks when the self-hosted Agent Proxy changes

An update to Claude Code's self-hosted Agent Proxy can change what the proxy permits. This note records the access controls that our update plan includes.

## Cloud identity

Our proxy's secrets file has an `identity:` entry. For such a proxy, a newer version can allow cloud calls that today's version refuses, and these include AWS writes and secret reads. The warning applies both to an in-place update and to setting up a new proxy, so three changes come before either:

1. Limit the hosts in the `identity:` entry to those that the proxy and sessions need.
2. Limit the grants of the proxy's cloud identity in the same way.
3. Set the variable that blocks dangerous cloud calls.

After the restart, we look in the proxy's log for an `agent_proxy_dangerous_cloud_calls_blocked` line, which is the post-update check for those blocks.

## Control of the proxy

We confirm which accounts can change the proxy's program, settings, and request hooks. Root and the proxy's own account are acceptable. A proxy that another non-root account controls gets no in-place update and no new Agent Proxy key. We would set up a new proxy on a machine of its own instead.

## Other features to recheck

Two more features need a test after an update when they're in use. For a request hook, we repeat steps 4 and 5 of the hook's installation procedure. For Anthropic-managed git, someone pushes from a session to a throwaway branch.